**Q: We're on Claude Platform on AWS and want to attach a KMS key to a Workspace. What value do we pass, and does it matter where the key lives? Ours is in a separate AWS account.**

On Claude Platform on AWS, pass the AWS KMS key's ARN as `external_key_id` in Update Workspace (`POST /v1/organizations/workspaces/{workspace_id}`). Location matters: your organization's own key must be a single-Region key, and its Region must be the same as the Workspace's.

A key outside the Workspace's AWS account, like yours, can be attached in only one way, which is by updating an active Workspace. The general conditions still hold: customer-managed encryption keys (CMEK) must be enabled for your organization, and the attached key can't later be detached or replaced.